Latency optimization, the work of cutting time per completed task on the Claude API, does not cover a workload that nobody is waiting on. Such a workload belongs with Batch Processing and with cost optimization, the `cost-optimize` workflow. A job that must finish sooner is a separate case and stays within latency optimization, where concurrent tasks and several items per request are its levers.